# Questions to ask before replacing an `anthropic_beta_telemetry_destination`

The Anthropic Terraform provider (public beta) manages OpenTelemetry destinations through `anthropic_beta_telemetry_destination`. Replacing one with `terraform apply -replace` has consequences for export.

**The API disabled the destination. Can a normal apply turn it back on?**
No. The `state` attribute, which tells whether the destination receives deliveries, is read-only, and Terraform does not change it. Use the Console or the API to enable the destination again.

**Would a replacement give an enabled destination?**
Yes, with a risk. `terraform apply -replace` deletes the old destination before creating the new one. If the API refuses the new destination, export stops.

**What in the workspace list can make a replacement fail?**
An archived workspace. The `workspaces` argument offers three optional nested attributes, `all`, `exclude` and `include`, and the last two take `workspace_ids`. An archived workspace can't be added to either set. One that is already listed is allowed to stay, yet a replacement fails until it has been removed from the configuration.

**What happens if that removal leaves no IDs?**
Coverage then depends on the mode. Without IDs, `include` covers no workspace, whereas `exclude` covers all of them.

**Are there limits on the IDs that remain?**
`workspace_ids` is a set of strings holding at most 100 workspace IDs, each of the form `wrkspc_...`. The order in which they are written does not count. A configuration that skips one workspace looks like this:

```terraform
resource "anthropic_beta_telemetry_destination" "example" {
  endpoint_url = "https://gateway.example.com"
  workspaces   = { exclude = { workspace_ids = ["wrkspc_..."] } }
}
```